Priya runs oncall for a ticketing company and has @Claude Tag in her incident channels. She worries that an odd-looking number will get posted as fact before anyone questions it, and she wants to know whether anything guards against that.

The claude-tag-oncall plugin, in Anthropic's claude-tag-plugins GitHub repository, ships a file for this purpose: `references/checklists.md`, titled "Investigation checklists". It is a reference for the plugin's `incident-investigate` skill. Two of its lists address misleading numbers. "Is it real?" covers the ways a healthy system produces a scary graph, and "Common measurement traps" covers ways a measurement distorts what happened.

The file states when to use them: "Run through the relevant list whenever a number surprises you, before you post it as a finding." The check therefore comes ahead of the post.